**I'm wrapping the Claude API's Stop Work call in our own HTTP client. Which Anthropic-specific headers does it take, and what values should I start from?**

The beta Stop Work endpoint, which stops a work item in a self-hosted environment, accepts three optional headers:

- `anthropic-version`, a string
- `anthropic-beta`, an array of beta values
- `anthropic-workspace-id`, a string

Working starting values for the first two are:

```
anthropic-version: 2026-10-21
anthropic-beta: managed-agents-2026-04-01
```

Anthropic's example requests send that same pair on the Claude API, on Claude Platform on AWS and on Google Cloud (Anthropic managed). Among those examples, `anthropic-workspace-id` appears in the Claude Platform on AWS request, set to `$ANTHROPIC_AWS_WORKSPACE_ID`. The examples also send `Content-Type: application/json` and the authentication that each platform uses.